**Q: My plan for swapping a vault credential is to delete the old one and create a new one, all from the agent's sandbox. Delete works there, so any problem?**

Yes, you can end up with no usable credential. In Claude Managed Agents (beta), archiving or deleting a vault or vault credential from a `limited` cloud sandbox is unaffected when the key comes from the session's organization. After that call the credential can't be used again, and for a vault the same holds for each credential in it. Creating the replacement from the sandbox can then fail with any key. Run both the removal and the creation from your own machine, CI or servers.